Claude Mythos 5.2, open only to verified organizations, compares with three other Claude models as follows. Prices are input / output per million tokens.

| Model | Price | Latency |
| :---- | :---- | :---- |
| Claude Mythos 5.2 | $8 / $40 | Moderate |
| Claude Opus 5.6 | $4 / $20 | Moderate |
| Claude Sonnet 5.6 | $2 / $10 | Fast |
| Claude Haiku 5.5 | From $0.10 / $0.50 | Fastest |

Each has a 1M context window and 128K max output. Latency labels are relative to the current lineup; real latency depends on prompt length, output length and thinking effort.